A status code often shows up in Claude Code messages, as in `API Error: 500 Internal server error` or `Request rejected (429)`. Most runtime errors in Claude Code correspond to an API error code, since every model response it shows is requested from the Claude API. To read the plain HTTP definition of such a code rather than its meaning within Claude Code, consult the Claude Platform error reference.